Page titles can mislead a developer who works with Claude Mythos 5.2, because two Claude Platform pages that cover the model carry its sibling's name. For advice on how to prompt it, the page is "Prompting Claude Fable 5.2". For what it can do, what changed in the API and its availability, the page is "What's New in Claude Fable 5.2" (`https://platform.claude.com/docs/en/models/fable-5-2/whats-new-fable-5-2.md`). Both serve users of Claude Fable 5.2 and of Claude Mythos 5.2.